**Questions and answers: terminal view or `--web` for a Managed Agents session**

*What are the two views?* The `ant` CLI can show an existing Claude Managed Agents (beta) session in two ways. `ant beta:sessions connect <session-id>` uses the terminal, and the same command with `--web` brings up the Console's session viewer in a browser.

*Where is the browser page hosted?* On your own machine. `ant` serves it at `127.0.0.1`, prints the address and opens your browser unless you pass `--no-browser`.

*Does the page hold my credentials?* No. It communicates only with the local `ant` process, and that process performs the API calls, so credentials never leave the CLI.

*What does Ctrl+C do in each mode?* With `--web`, it ends the local server, which runs until then. In the terminal view, it detaches you and leaves the session running.

*Can I reuse the printed address?* Only by reloading the tab where you first opened it. The address admits one opening inside a two-minute window, and viewing elsewhere means running the command again.

*Which view suits a multiagent session?* Pick the browser if you need each thread, since it follows all of them. The terminal shows the primary thread, where coordinator-subagent messages appear.

*Can I act on a finished session from the terminal?* Not if it is `terminated` or archived. In those cases `ant beta:sessions connect` gives read-only access.